# Design note: making a Claude Code policy hook hold when things go wrong

A policy hook in Claude Code is a handler, often on `PreToolUse`, whose job is to stop certain actions. Its design has to cover bad output, a failed start and a hang.

**Bad or conflicting output.** Exit code 2 is sturdy here. If the hook exits 2 with JSON that fails schema validation, the action is still blocked, stderr serves as the reason, and the debug log records the validation failure. If the JSON is valid, Claude Code reads its fields, yet `"allow"` as the `permissionDecision` does not release the action. On `Elicitation` and `ElicitationResult`, `hookSpecificOutput` from an exit-2 hook is ignored.

**A failed start.** A script that never runs cannot exit 2. The sign is the shell's `No such file or directory` message for the script's path, and the fix is in the configured path. Watch the first run for a `hook failed` notice.

**A hang.** A command, HTTP or MCP tool hook is canceled at its timeout and its output is discarded, except a background command hook with `async: true`. Most events then receive no decision. `PreModelSwitch` is different, since the cancellation blocks the model switch.

To block on a failed start or a timeout, set `onFailure` (Claude Code v2.1.295 or later; v2.1.328 or later for `mcp_tool` hooks), as in this `.claude/settings.json`:

```json
{
  "hooks": {
    "PreToolUse": [
      {
        "matcher": "Bash",
        "hooks": [
          {
            "type": "command",
            "command": "node",
            "args": ["${CLAUDE_PROJECT_DIR}/.claude/hooks/check-command.js"],
            "onFailure": "block"
          }
        ]
      }
    ]
  }
}
```